**Giving an agent a function it can call**

Suppose an agent should search a knowledge base by a text query. Write an `async def` function that accepts one dict and returns a dict, pull the input out with `args.get("query", "")`, and hand back the answer through `_text_result(...)`, a helper belonging to the Claude Agent SDK workshop (`anthropics/agent-sdk-workshop`). The function becomes a custom tool once a name, a description and a schema such as `{"query": str}` are attached with the Python `@tool` decorator:

```python
@tool("search_knowledge_base",
      "Search the internal knowledge base for articles matching a query.",
      {"query": str})
async def search_knowledge_base(args: dict) -> dict:
    query = args.get("query", "")
    return _text_result(...)
```